**Migration repeatability**

The migration, which is the database schema change that runs before self-hosted Claude Managed Agents servers start, is safe to repeat. That property shapes how you recover from a failed upgrade:

1. Read the migration log and the server log.
2. Fix the cause.
3. Start the new release again.

On Kubernetes, the migration log might be gone by the time you look. In that case, rerun `helm upgrade` and read the log while Helm waits.